**Can I always add text next to my `tool_result` blocks?**

No, the Claude API has two cases where you can't. The user message with the tool results must contain `tool_result` blocks and nothing else when Claude's turn did either of these:

- It also called a server tool that has no result yet.
- It used programmatic tool calling.

In either situation, keep the extra text, such as something your user typed while Claude was working, and add it to the next user message. Outside those two cases, a text block placed after the last `tool_result` is the right spot for your user's words, provided you add it before sending the message.